# Decision guide: Claude Code in VS Code with an Enterprise Admin Console organization

Developers who use the Claude Code extension for VS Code, in an organization managed from the Enterprise Admin Console, do several sign-in tasks in a terminal. Find the situation that matches yours.

**You are preparing to sign in.** Update both the VS Code extension and the `claude` command. The command's minimum version depends on the organization's setup:

| Setup | Minimum `claude` version |
|---|---|
| Organization sign-in | 2.1.336 |
| In-app Google sign-in | 2.1.340 |
| In-app Workforce Identity or Entra ID sign-in | 2.1.345 |

An update that stops short of the version you need calls for a switch to the latest release channel.

**Your organization has a second sign-in for its gateway or cloud provider.** Terminal users run `/login` inside Claude Code. When that sign-in goes through your identity provider, Google, or Microsoft Entra ID, VS Code users run this in a terminal instead:

```text
claude auth login --organization-gateway
```

With an Amazon Bedrock proxy, start the conversation again afterward.

**The panel stays on its sign-in screen, and your organization uses a gateway.** Update the VS Code extension to 2.1.336 or later.

**A colleague approved settings, but nobody asked you.** The **Managed settings require approval** prompt, which covers settings such as the gateway's address or the provider's base URL, belongs to interactive terminal sessions. There the developer selects **Yes, I trust these settings**, and declining makes Claude Code exit and ask again at the next start. The VS Code extension and `claude -p` skip the question and use the settings immediately.

**You want your own account back.** Open a terminal, run `claude auth login`, and select your own account. To sign out of everything, run `claude auth logout` there.